Fishing boats leave the harbor at dawn, and a fleet-planning script that checks on an agent's route suggestions was once still stuck at noon, despite `timeout=(5, 60)` on its HTTP call. The script polls Claude Managed Agents events by hand in Python. That `requests` setting, like `httpx.Timeout(120)` in `httpx`, is a per-chunk read timeout. It resets on every byte received and does not cap the call's total duration, so a slowly trickling response can block forever.

A hard wall-clock deadline has to be added separately. One way is to track `time.monotonic()` at the loop level and exit explicitly. The other is to wrap the call with `asyncio.wait_for()`.

```python
import time

deadline = time.monotonic() + 600
while True:
    if time.monotonic() > deadline:
        raise TimeoutError("gave up waiting for the session")
    ...  # poll for events
```

Better still, poll through the SDK's `client.beta.sessions.events.list`, which is preferred over raw HTTP calls.